**Q: I put detailed usage tips for the model in the `description` of my MCP server's `serverInfo`. That's how the model learns to use my server, right?**

That's the wrong field. In the Model Context Protocol (MCP), the `description` inside `serverInfo` is meant for display and logging. It isn't intended for the model.

Guidance about using your server as a whole belongs in the `instructions` field of the `server/discover` result, which the AI application can add to the model's context:

```json
{
  "instructions": "Call searchFlights and searchHotels before bookVacation. Search results expire after 10 minutes."
}
```

Move your tips there. Even then, the model might not see or follow them, so enforce permissions and limits in the server's own code.